`retired_keys` and `retired_buckets` are lists in the example response of the Claude API's beta Update Google-Managed Data Controls endpoint, which manages user profile settings for Claude on Google Cloud's Agent Platform. `retired_keys` sits inside `cmek` (the customer-managed encryption key control) beside its `type`, and its entry has `external_key_id`, `region` and `expires_at`. `retired_buckets` sits inside `storage` (the customer-owned storage control) beside its `type`.

```json
{
  "cmek": {
    "retired_keys": [
      {
        "expires_at": "2026-09-29T09:14:03Z",
        "external_key_id": "ekey_01SDCCSbTxrXDpWc1phhtcfK",
        "region": "us"
      }
    ],
    "type": "disabled"
  },
  "storage": {
    "retired_buckets": [],
    "type": "disabled"
  }
}
```